**Q: Can I recover the old client ID or header name for our MCP directory listing from the Claude Compliance API activity feed?**

No. Credential values, client IDs and header names aren't recorded on `mcp_directory_server_updated` activities in `GET /v1/compliance/activities`. For a credential action on an MCP (Model Context Protocol) directory listing, meaning `credential_set`, `credential_rotated` or `credential_cleared`, you get only the kinds of credential that changed. They appear in the optional `credential_types` array, whose entries are `client_id`, `client_secret`, `header` or `unspecified`. The relevant fields of such an activity look like this:

```json
{
  "type": "mcp_directory_server_updated",
  "action": "credential_rotated",
  "credential_types": ["client_secret"]
}
```

An entry of `client_id` or `header` tells you which kind changed, but not the ID or the header's name.